Spring enrollment has closed, and the professor running an expungement clinic needs to record her new roster. She also wants to check how deadline warnings are set and whether the expungement material is switched on.

The legal-clinic plugin in Anthropic's anthropics/claude-for-legal repository keeps these in three sections of its clinic profile. Semester covers the current semester, active students, rollover rules and the handoff memo format. Output safeguards covers plain-language standards for client-facing outputs, deadline warning rules and privilege labeling. Practice-area templates records which templates are active, such as immigration, housing, small business, family and expungement, along with any local overrides.

Typing `/legal-clinic:customize` shows each section with a one-line summary of its current value. She can then choose Semester and give the new list of active students.